System prompts and user messages should never carry API keys in Claude Managed Agents (beta), even as a workaround when a vault credential doesn't fit. A key written into either one persists in the session's event history. Store the secret in a vault, where Anthropic injects it after requests leave the sandbox, or register a custom tool so that your orchestrator holds the key and makes the call.